**Q: If cram mode in Anthropic's Law Student plugin marks a topic as high-yield, I can take it that the topic will be on my bar exam, can't I?**

No. In the `study-plan` skill of the anthropics/claude-for-legal repository, cram mode (forced with `--cram`) prioritizes high-yield topics based on multi-year bar exam release patterns, specifically MBE/MEE subject frequency. That tells you what has appeared often in the past, not what will appear on your exam. The skill instructs Claude to flag any "this is definitely on the exam" claim with this tag:

```
[UNCERTAIN — past frequency is not a prediction]
```

A high-yield label is therefore a way to rank limited study time, and it carries no guarantee about exam content.